**Worked example: a collector with its own traces path**

A team runs an OpenTelemetry collector at `gateway.example.com` that takes traces on `/custom/traces` and expects an `authorization` header. They want traces from two workspaces. They register a telemetry destination in the Claude API with `POST /v1/organizations/telemetry_destinations`, using placeholder workspace IDs here.

```json
{
  "endpoint_url": "https://gateway.example.com",
  "display_name": "Staging traces",
  "workspaces": {
    "type": "include",
    "workspace_ids": ["wrkspc_A", "wrkspc_B", "wrkspc_A"]
  },
  "headers": { "authorization": "Bearer example-token" },
  "traces": { "endpoint_url": "https://gateway.example.com/custom/traces" }
}
```

The repeated `wrkspc_A` is added once, so the list holds two workspaces, far below the cap of 100 IDs per request. Had the API refused either ID, it would not have created the destination. Had the team omitted `workspace_ids`, the list would have started empty. The optional `display_name` is a label for people and fits within its 1 to 255 characters.

Traces are posted to `https://gateway.example.com/custom/traces` exactly, with nothing appended. That URL may use any path, but it has to share its scheme, host and port with `endpoint_url` and follow that URL's other rules. Every delivery carries the `authorization` header. Reading the destination back shows the name in `header_names`, and the token itself is never returned.

Later the collector's path changes. The team updates `traces.endpoint_url` alone, and the registered headers are kept. When the collector finally adopts the standard path, they send `null` for `traces.endpoint_url`. The update removes the setting, and traces then go to `https://gateway.example.com/v1/traces`, the base URL with `/v1/traces` appended.